**While reading transcripts I noticed that some tool results from my browser agent finish with a `browser_state` block and others don't. Is my driver dropping it?**

Check whether the results without it are errors, because that pattern is expected. In the browser toolset of the Anthropic Python and TypeScript SDKs (beta), a successful result ends with a `browser_state` block, and an error result has none.

The block is built from your driver's state report, which comes from `_browser_state` in Python or `browserState` in TypeScript. The rest of what Claude reads is determined by the return value of the member, meaning the browser action that ran. For example, `screenshot` produces one image block, and `get_page_text` produces the string it returned.